Before any component of a new Claude Code plugin is implemented, plugin-dev's guided workflow calls for a detailed specification of each one. Claude is told to get there by finding what remains underspecified in every planned component, grouping all questions into sections by component type, and holding implementation until the user replies. The step is marked critical and must not be skipped. It is Phase 3, Detailed Design & Clarifying Questions, of the `/plugin-dev:create-plugin` command.